**I decoded the JWT my pod presents for Claude API federation. Which field says who signed it, and which says which pod or job it is?**

Read `iss` for the first and `sub` for the second. In the JWT that a workload presents for Workload Identity Federation, the `iss` claim identifies the identity provider, for example `https://token.actions.githubusercontent.com`. That exact value is what you register as the issuer URL in the Claude Console.

The specific workload is identified by `sub` together with the token's other claims, so `sub` isn't the only field that matters. A federation rule, which maps matching JWTs to a service account, can test them through a `subject_prefix` such as `system:serviceaccount:prod:worker`, a map of exact claim values, or a CEL `condition`.